**How to scope a first project on Claude in Amazon Bedrock from Europe, the Middle East or Africa**

These steps apply to the Messages API on Amazon Bedrock's `bedrock-mantle` endpoint.

1. **Confirm the features.** Requests go to `/anthropic/v1/messages`. They can use prompt caching, thinking, citations, structured outputs and tool use, which includes the Bash, Browser use, Computer use, Memory and Text editor tools. Resumable Messages works too, but it is in beta.

2. **Start from the global endpoint.** It routes dynamically over every available region for maximum availability, at no premium. Check that your model is among those it serves: Claude Haiku 5.5 and 4.5, Claude Sonnet 5.5 and 5, Claude Opus 5.5, 5, 4.8 and 4.7, and Claude Fable 5.1 and 5.

3. **Narrow the routing only if data residency requires it.** A regional endpoint resolves to the one AWS region you specify and carries a 10 percent premium over global. To cover several regions in one geography, use an inference profile, of which there are four: US, EU, JP and AU.

4. **See what your region offers.** Global and EU are both available in all eight European regions: Ireland (`eu-west-1`), London (`eu-west-2`), Paris (`eu-west-3`), Frankfurt (`eu-central-1`), Zurich (`eu-central-2`), Milan (`eu-south-1`), Spain (`eu-south-2`) and Stockholm (`eu-north-1`). Ireland and Stockholm also support direct single-region routing without an inference profile.

5. **Expect fewer choices nearby.** Tel Aviv (`il-central-1`), UAE (`me-central-1`) and Cape Town (`af-south-1`) list Global as their only endpoint type.